A video rendering service builds its `tools` array with a helper that stamps the same options onto every entry. After the developer adds the wait tool, requests start failing with a 400 error. The cause is that the wait tool (`wait_20261101`), an Anthropic-defined client tool that is part of async tools on the Claude API, is an exception among tool definitions.

Of the six optional tool definition properties, it accepts only `cache_control`, which sets a prompt-cache breakpoint. The API returns a 400 error when it carries any of these:

- `strict`
- `defer_loading`
- `allowed_callers`
- `input_examples`
- `eager_input_streaming`

The fix is to have the helper skip those five for the wait tool's entry. This applies even to `defer_loading`, which other tools broadly support for on-demand loading through tool search.